**Who made the call, and what does the result hold?**

Being a custom tool doesn't guarantee that a given call can be answered early and finished later on the Claude API. The origin of the call matters: if code that Claude wrote made it, which is programmatic tool calling, async handling is unavailable. The contents of the answer matter too: a result with `tool_reference` blocks disqualifies the call. In that second case the application lets the tool finish and returns the blocks in a single final first result, with no running result before it.